A crossword-clue generator built on Claude was tested twice, once as it stood and once with a tighter prompt. The developer saved the second run in a folder called `v1-shorter-clues`, built the report, and found only the first run listed. No error or warning appeared.

The folder name is the first thing to check. An eval measures a Claude app against test cases, and each tested version is a variant with its own directory. The report builder in the claude-api skill reads only directories named exactly `baseline` or `v<N>`, meaning `v1`, `v2` and so on. Names such as `v1-better-prompt` or `variant_a` are silently ignored.

Renaming the folder to `v1` brings the run into the report. The words "shorter clues" can move to the first line of `change.md` inside that directory.